**Q: A coworker wants to strip the `1:`, `2:` prefixes from the file contents we hand back to Claude's text editor tool, since they're optional anyway. Do we lose anything?**

Your coworker is right that they are optional: a `view` result for `str_replace_based_edit_tool` does not require line numbers. Two parameters depend on them in practice, though. Numbered output is essential for Claude to successfully use `view_range`, which examines a specific section of a file, and `insert_line`, which tells the `insert` command where to add content. Both take line numbers. A numbered result looks like this:

```
1: def is_prime(n):
2:     """Check if a number is prime."""
3:     if n <= 1:
```

Keep the prefixes if you want partial views and precise insertions to work, and begin counting at 1, because `view_range` is 1-indexed.